**V2 sessions and multi-turn context**

A V2 session in the TypeScript Agent SDK (0.2.x or earlier, removed in 0.3.142) persisted context across exchanges. Calling `send()` again on the same session and iterating `stream()` again continued the conversation. In this example, Claude (`claude-opus-4-7`) remembers the first turn when the second one arrives.

```typescript
await using session = unstable_v2_createSession({ model: "claude-opus-4-7" });

await session.send("What is 5 + 3?");
for await (const msg of session.stream()) {
  // first response
}

await session.send("Multiply that by 2");
for await (const msg of session.stream()) {
  // second response
}
```